`corpus.duckdb` is where payer-supplied data lands in the fraud-detection skill of Anthropic's healthcare repository. The tables `claims`, `claim_lines`, `claim_dx`, `members`, `enrollment` and `inpatient_stays` are not public. They come from the customer's claims system or 834 feeds and are mapped into the database according to `LOAD-CLAIMS.md`. The skill's layer of public reference tables never substitutes for these payer tables.